FlitIQ — FMCSA Carrier Intelligence is a plugin listed in the Claude marketplace. With it, a user can look up U.S. motor carriers, check their CSA safety scores, verify their insurance, and save carriers to a FlitIQ pipeline, all without leaving Claude. Access is conditional: the plugin requires a FlitIQ subscription at the Pro or Team level.